Marcus works on a retail platform team whose shell sessions already hold AWS access keys and a session token. He wants to set up a Claude agent with those credentials.

Claude Platform on AWS offers the Create Agent endpoint of the Managed Agents beta at a regional address, with requests signed using AWS SigV4:

```bash
curl https://aws-external-anthropic.$AWS_REGION.api.aws/v1/agents \
    -H 'Content-Type: application/json' \
    -H 'anthropic-version: 2026-10-21' \
    -H 'anthropic-beta: managed-agents-2026-04-01' \
    --aws-sigv4 "aws:amz:$AWS_REGION:aws-external-anthropic" \
    --user "$AWS_ACCESS_KEY_ID:$AWS_SECRET_ACCESS_KEY" \
    -H "x-amz-security-token: $AWS_SESSION_TOKEN" \
    -H "anthropic-workspace-id: $ANTHROPIC_AWS_WORKSPACE_ID" \
    -d '{"model": "claude-opus-5-5", "name": "Catalog Agent"}'
```

The region appears twice, in the hostname and in the `--aws-sigv4` value. The `--user` option supplies the key pair, `x-amz-security-token` carries the session token, and the `anthropic-workspace-id` header names the workspace. The beta header remains required.